**Q: Agent SDK effort: it's just low, medium and high, correct?**

There are five levels. The Claude Agent SDK's `effort` option, which sets how much reasoning Claude applies, accepts these values in Python and TypeScript:

- `"low"` gives minimal reasoning and fast responses, which suits file lookups and listing directories.
- `"medium"` gives balanced reasoning for routine edits and standard tasks.
- `"high"` gives thorough analysis for refactors and debugging.
- `"xhigh"` gives extended reasoning depth for coding and agentic tasks, on the models that support it.
- `"max"` gives maximum reasoning depth for multi-step problems requiring deep analysis.

So two levels sit above `"high"`. Keep in mind that `"xhigh"` depends on model support, and some models don't support the effort parameter at all.